`forward-proxy-ca.crt` is the certificate file used when you build Claude Enterprise MCP tunnel stack images for a forward proxy. It holds two certificate authorities (CAs) at one time only: before the forward proxy's CA changes, when you put both the old and the new certificate in it. Build the images, pin the digests and apply the change. Once the CA has changed, build, pin and apply again with only the new certificate in the file.